`FileListParams`, a class in `com.anthropic.models.beta.files`, configures `client.beta().files().list(...)` in the Anthropic Java SDK. To list the files of one Managed Agents session, set `.scopeId(session.id())` and add the beta value `managed-agents-2026-04-01` with `.addBeta(...)`. The call returns a page object, and `page.autoPager()` iterates over all of the entries.

```java
import com.anthropic.models.beta.files.FileListParams;

var page = client.beta().files().list(FileListParams.builder()
    .scopeId(session.id())
    .addBeta("managed-agents-2026-04-01")
    .build());
for (var entry : page.autoPager()) {
    System.out.println(entry.id() + " " + entry.filename());
}
```